Holding an agent in production to the network limits that were agreed takes three things that keep working. Each edit under `policy/` goes through `agentpolicy check` in CI, using the real prover on `PATH`, which `.github/workflows` installs at a version pinned by checksum. No worker starts until the dispatcher has proved its sandbox. And the audit collector stays up, since what it records is your evidence of which destinations the agent actually reached. Together these belong to the Run phase of the NVIDIA OpenShell openshell-policy quickstart in the anthropics/claude-quickstarts repository.